**`onUserShareStatusChanged`, `onUserAudioStatusChanged`, `onChatNewMessageNotify` and `onVideoCanvasSubscribeFail`**

`onUserShareStatusChanged` is the `IZoomVideoSDKDelegate` callback in the Zoom Video SDK for Windows where an app subscribes to screen share, using the `shareAction` parameter. `onUserAudioStatusChanged` tracks mute/unmute. `onChatNewMessageNotify` handles chat messages, and `onVideoCanvasSubscribeFail` handles video subscription failures. All four are among the callbacks that the Zoom plugin's delegate reference rates most important.

```cpp
void onUserShareStatusChanged(IZoomVideoSDKShareHelper* helper,
                              IZoomVideoSDKUser* user,
                              IZoomVideoSDKShareAction* shareAction) override {}
void onUserAudioStatusChanged(IZoomVideoSDKAudioHelper* helper,
                              IVideoSDKVector<IZoomVideoSDKUser*>* userList) override {}
void onChatNewMessageNotify(IZoomVideoSDKChatHelper* helper,
                            IZoomVideoSDKChatMessage* messageItem) override {}
void onVideoCanvasSubscribeFail(ZoomVideoSDKSubscribeFailReason reason,
                                IZoomVideoSDKUser* user, void* handle) override {}
```